# Practice problems: Claude Platform prices

MTok means one million tokens. The Batch API is asynchronous processing at a discount, and fast mode is faster output at a premium price.

**1. A batch job uses 10 MTok of input and 2 MTok of output. Price it on Claude Sonnet 5.6, Opus 5.6, Opus 4.7 and Fable 5.2.**

- Sonnet 5.6 at $1/$5 (shared with Sonnet 5.5 and 5): $20.
- Opus 5.6 at $2/$10 (shared with Opus 5.5): $40.
- Opus 4.7 at $2.50/$12.50 (shared with Opus 5, 4.8, 4.6 and 4.5): $50.
- Fable 5.2 at $4/$20 (shared with Mythos 5.2): $80.

Other batch rates include $5/$25 for Fable and Mythos 5.1 and 5, $1.50/$7.50 for Sonnet 4.6, and $0.50/$2.50 for Haiku 4.5.

**2. Rank the fast mode models by output price.**

Claude Opus 5.6 and Opus 5.5 are lowest at $40/MTok ($8 input). Opus 5, where fast mode is a research preview, is $50 ($10 input). Fable 5.2 and Mythos 5.2 are $80 ($16 input). Prompt caching and data residency multipliers are added on top of these prices.

**3. A Claude in Microsoft Foundry deployment hosted on Azure uses US Data Zone Standard. What does $200 of standard-priced usage become?**

It becomes $220. That deployment type keeps inference in the United States, matches `inference_geo: "us"` on the Claude API, and has the same 1.1x multiplier.

**4. Does the 1.1x rule predict an Amazon Bedrock bill?**

No. Bedrock and Claude Models on Google Cloud (Google managed) are partner-operated and have their own regional pricing. The multiplier belongs to the first-party Claude API, Claude Platform on AWS, Claude Models on Google Cloud (Anthropic managed) and Foundry's US Data Zone Standard deployments.